`~/.claude/`, `~/.claude.json`, and `~/Claude/` are shared between Claude Desktop on third-party (3P) and standard Claude Desktop, the mode where users sign in to claude.ai. Turning on the migration to Claude Enterprise doesn't end the sharing; it means that standard Claude Desktop also copies the data that the migration covers. No configuration key moves any of the three locations. They sit in the user's home directory, so every OS user account on a device has its own set.